`AnthropicRolesNameTheirPurpose` is the trust policy statement that allows `sts:SetSourceIdentity` on the roles in Anthropic's Enterprise Frontier Safeguards (EFS) CloudFormation template for a customer-held Amazon S3 bucket. Both it and the `sts:AssumeRole` statement require an `sts:SourceIdentity` that states the caller's purpose:

| Role | Accepted source identity |
|---|---|
| ingest | `anthropic-efs-ingest` |
| read | `anthropic-efs-read` |
| media erasure | `anthropic-efs-purge` |
| verify | `anthropic-efs-verify` |
| maintenance | `anthropic-efs-maint-manifest`, `anthropic-efs-maint-rewrite`, `anthropic-efs-maint-reclaim` or `anthropic-efs-maint-backstop` |

The media erasure role's identity ends in `purge`, which differs from the suffix of its role name.